**Can I confirm my plugin's current version still passes content scanning by posting the same version ID again? It's already pinned. (Claude Enterprise)**

That won't test anything. In the Claude Enterprise Plugins API, when a plugin is already pinned and no version is waiting, sending its currently served version to `POST /v1/organizations/plugins/{plugin_id}` skips the scan check. It changes no field and records no event either.

The request still has one effect that no field shows: it sets the pin through the API. After that, saves in claude.ai stop changing the served version until someone chooses a version in claude.ai or a publish into the plugin goes through. To see scan status, read `content_scan` from `GET /v1/organizations/plugins/{plugin_id}`.